**How to write the top of an Equity Research Tear Sheet**

These steps follow the tear-sheet skill in the S&P Global partner-built plugin (anthropics/financial-services on GitHub) for its Equity Research Tear Sheet, a snapshot for buy-side and sell-side analysts.

**Step 1: Budget the space.** The sheet defaults to a single page, the convention for equity research, and grows to 2 pages if the user asks for more room. Sections run in priority order and are cut from the bottom to fit one page. Company Header and Business Description rank first and second, ahead of Valuation Snapshot and Consensus Estimates.

**Step 2: Lay out the header.** Build a compact key-value block as a two-column borderless table. Put ticker (exchange), sector / industry and HQ on the left. Put stock price, 52-week range, market cap, EV (enterprise value), shares outstanding and beta on the right.

**Step 3: Rewrite the description.** Produce 2-3 tight sentences in original wording for an analyst audience. The CIQ (S&P Capital IQ) company summary is an input and must not be pasted verbatim; the output should be concise and thesis-oriented.

**Step 4: Adjust for how well the company is known.** For a well-known, widely covered company, assume the analyst understands the basic business. Open with what is changing, such as strategic pivots, portfolio reshaping or new growth vectors, and avoid a Wikipedia-style overview. The skill's example for a Fortune 500 company drops "provides financial data to institutions." in favor of "Reshaping its portfolio toward higher-margin data and analytics businesses, with a pending Mobility spin-off and aggressive AI investment through its Kensho subsidiary." For a lesser-known company, a brief "what they do" sentence is appropriate before the thesis-relevant dynamics.